A tutoring platform lets school administrators tighten how much a lesson-planning agent may spend, even mid-task. One administrator lowers a $5 limit to $1 on a job that has already used about $1.40, and the request fails with a 400 error:

```
budget.max_list_cost must be greater than the session's consumed list cost
```

The agent runs on Claude Managed Agents (beta), where a session budget's cap is the `max_list_cost` field. A session update may move that cap in either direction, so lowering it is allowed. The new value must, however, be strictly greater than the session's consumed list cost, meaning everything used so far priced at public list rates. A value equal to the consumed cost fails too.

Amounts are strings in US cents. For this job `"100"` is refused, while `"200"` ($2) would be accepted as a lower cap.